**Q: In the MCP TypeScript SDK, what turns away callers with no token or the wrong permissions, and what status codes do they see?**

That job belongs to `requireBearerAuth`, exported by `@modelcontextprotocol/express` in the Model Context Protocol (MCP) TypeScript SDK. It calls your token verifier on every request. A missing or invalid token gets a `401` challenge, while a missing scope gets a `403` challenge.

```typescript
const requireAuth = requireBearerAuth({
  verifier: { verifyAccessToken },
  requiredScopes: ["mcp:tools"],
  expectedResource: MCP_SERVER_URL,
  resourceMetadataUrl: getOAuthProtectedResourceMetadataUrl(MCP_SERVER_URL),
});
```

`verifyAccessToken` is a function you write that checks the token and returns an `AuthInfo` object. `MCP_SERVER_URL` is the URL clients connect to, and `getOAuthProtectedResourceMetadataUrl` comes from the same package. The `expectedResource` option needs `@modelcontextprotocol/express` 2.0.2, because earlier versions ignore it.